Fifteen researchers share one floor at Noor's consultancy, and they already look over each other's work at lunch. An approval queue for every handy Claude workflow would only add delay. For a team like this, Claude Enterprise has the "Fully open" posture, a posture being the organization's rule for who may create, share, and scale customizations such as skills (packaged workflows Claude loads for a task) and plugins. It suits a small or high-trust organization where members would sanity-check each other anyway and formal review would only slow them down. Noor turns all sharing on and sets Publishing, the control for submissions to the organization library, to "Open". Anyone can then build, share, and install. Vetting is social rather than procedural, and nothing gates the spread, so checking depends on colleagues doing it.